Noah tested his plugin from the command line by pointing Claude Code at a local folder each time he launched it. Now he is building an agent with the Agent SDK and wants that agent to load the same plugin. He is considering installing it on every machine just to make it available.

The Agent SDK has its own counterpart to what he did in the shell. Its `plugins` option is the equivalent of Claude Code's `--plugin-dir` flag. That flag loads a plugin for one session only, without installing it, and takes a directory, a `.zip` archive, or a folder of plugins. On the command line, Noah's launch looked like this:

```bash
claude --plugin-dir ./my-plugin
```

In his Agent SDK program, he uses the `plugins` option for the same purpose.